**With Claude Code's Bash sandbox on, my secrets are hidden from Claude's commands, aren't they? I've got a token exported in my shell.**

Only some of them are. Claude Code v2.1.341 and later hide common credential locations from sandboxed commands by default. Your other credential files remain readable, and secrets you exported as environment variables remain visible, which includes that token.

To limit the access, deny each file, folder, and variable in the `sandbox.credentials` setting in `~/.claude/settings.json`. For an exported variable named `GITHUB_TOKEN`, the entry looks like this:

```json
{
  "sandbox": {
    "credentials": {
      "envVars": [{"name": "GITHUB_TOKEN", "mode": "deny"}]
    }
  }
}
```

Files and folders go in a `files` list under the same setting. Blocking Claude's Read tool as well takes a `Read` deny rule.